A quality manager at a trial sponsor keeps seeing the same kind of error at one site and wants it to stop. The clinical-trial-protocol skill in Anthropic's life-sciences repository describes four ways of managing protocol deviations, which are departures from the protocol. Root cause analysis investigates why the deviation happened. Corrective action is put in place to prevent recurrence. Preventive action identifies and addresses potential deviations before they occur. Monitoring trends means tracking deviation rates to identify systemic issues, which suits her repeating error. The skill also notes an effect on analysis that her biostatistician colleague will care about: major deviations, those affecting safety, rights, welfare, data integrity or results, may exclude a participant from the per-protocol (PP) population. The skill words this as "may," so exclusion is possible but not automatic.